**Q: Once the Promptfoo run for the Claude cookbook's classification guide finishes, where do I actually see how it did?**

The first place is your terminal. When the classification evaluation in Anthropic's claude-cookbooks repository completes, the terminal prints the results for each row in the dataset. After that, you can go back to the tutorial notebook, `guide.ipynb`, to analyze the results. There are other ways to view them too. The configuration file `promptfooconfig.yaml` defines the path for an output file, and Promptfoo, the tool that runs the evaluation, can output results in many formats. As an alternative, you can use Promptfoo's web UI.